**We'd like a person to sign off on each thing Claude does instead of Claude okaying its own actions. Which admin option handles that?**

Turn off Allow "Automatically approve" mode in Organization settings. It's one of the settings that applies to the new unified Claude experience (Chat and Cowork unified) on Enterprise plans. With it off, users can't let Claude approve actions on its own, and the user must approve each one, including using tools, editing files, and browsing websites. Also look at the separate Allow "Skip all approvals" mode setting, which governs acting without asking at all and, in the unified experience, applies to scheduled tasks and the built-in browser.